**Using a language model as the judge of summary quality**

Claude can play two parts in a legal summarization project on the Claude API: it can write the summaries, and it can assess their quality. For the second part, the developer prepares a scoring rubric that fits the project's specific needs. The rubric might cover whether a summary is accurate, whether it is complete and whether it is coherent. Claude or another large language model (LLM) then evaluates the generated summaries against the rubric. The name for this method is LLM-based grading.